Every spring and autumn, a regional auction house generates lot descriptions for its printed catalog with a script that calls the Claude API. The script worked in March 2026. When the cataloger ran it for the autumn sale, each of the 400 lots came back with an error, even though the API key and the prompts had not changed.

The cause was the model named in the script's configuration: `claude-opus-4-20250514`. Anthropic retired that model, Claude Opus 4, on June 15, 2026. From that date every request to it on the Claude API returned an error, so retrying or rewording the prompts could not help.

Anthropic's recommended replacement for Claude Opus 4 was Claude Opus 4.8. The repair is to stop sending `claude-opus-4-20250514`, point the script at Claude Opus 4.8, and run the lots again.